**If the first request in my Claude batch writes the shared system prompt to the cache, every later one is guaranteed to read it, right?**

There's no such guarantee. The Message Batches API does support prompt caching, but cache hits are provided on a best-effort basis. Batch requests are asynchronous, and they can be processed concurrently and in any order. The request you listed first may not run first, and several requests with the same prefix may be in progress at once.

Plan your costs with some misses in mind. To improve the hit rate, use the 1-hour cache: send a batch containing a single request with the shared prefix and a 1-hour cache block, monitor it, and submit the remaining requests as soon as it completes.